Did the model you asked for handle this turn, or did a different one? With the Claude API's server-side fallback beta, which retries refusals on another model, the handover markers in `content` can't settle that alone. Once a fallback model has answered, sticky routing sends later turns that set `fallbacks` directly to it, and those responses contain zero `fallback` blocks and list nothing for the requested model. The per-attempt usage list still reveals the switch. Scan `usage.iterations` and treat any entry whose type is `fallback_message` as proof that a fallback model ran.